**A wrapper span such as `handle_ticket` for a session**

`handle_ticket` is the application-owned OpenTelemetry span that the Claude Cookbook's Python example wraps around a Claude Managed Agents session, the way a web handler or queue consumer would. All SDK requests and local tool runs inside it share one trace. After creating the session, the code tags the span with the session ID:

```python
with tracer.start_as_current_span("handle_ticket") as span:
    session = client.beta.sessions.create(
        agent=agent.id, environment_id=environment.id, betas=BETAS
    )
    span.set_attribute("anthropic.session.id", session.id)
```

`tracer` is your OpenTelemetry tracer and `BETAS` holds your beta values. Calls outside any parent span, such as `agents.create` and `environments.create` in that example, each land in a separate trace. Claude's tracing is in beta.